`DefaultHttpxClient` and `DefaultAsyncHttpxClient` are the HTTP client classes to use when customizing networking in the Anthropic Python SDK. The first is for synchronous code and the second for asynchronous code. Both preserve the SDK's default configuration, such as timeouts and connection limits, which is why they are preferred over raw `httpx2.Client` and `httpx2.AsyncClient`. Here `httpx2` is the `httpx` fork that the SDK uses to send Claude API requests, and the customized client is passed as `http_client`.